**Can you show how clinical-note-extract handles family-history sentences, including negative and uncertain ones?**

The example table for clinical-note-extract, a skill in Anthropic's anthropics/healthcare repository, has three such sentences. Each is coded on three independent axes, given here in the order presence/temporality/experiencer:

- "Mother with breast cancer." is `present` / `current` / `family_member`.
- "No family history of early CAD." is `absent` / `current` / `family_member`.
- "Father may have had Huntington's." is `possible` / `historical` / `family_member`.

All three set experiencer to `family_member`, the value for a finding asserted of a relative. The first moves only that axis off default, the second also moves presence, and the third moves all three axes. The CAD sentence keeps temporality at `current`.